**Which Claude model balances being quick with being smart?**

*I'm adding Claude to an internal tool for routine day-to-day jobs. I want a sensible middle ground, and I'd like to know what it costs before I pitch it to my manager.*

Claude Sonnet 5.6 is the model positioned for everyday tasks, and it offers the best combination of speed and intelligence among current Claude models. Pass `claude-sonnet-5-6` as the model ID in your request. The price is $2 per input MTok and $10 per output MTok (an MTok is a million tokens). For your manager's comparison, that is half of what Claude Opus 5.6 costs, at $4 per input MTok and $20 per output MTok.